Whenever the ngrok tunnel gets a new URL, the bridge between Linear and Claude Managed Agents needs two edits: one in `.env` and one in the Linear OAuth app. Linear compares the redirect URI with the app's registered callback URL character for character and refuses the token exchange on any mismatch. That URI goes out twice, on the authorize redirect and on the exchange, and the quickstart's `src/oauth.ts` assembles it as `${BASE_URL}/oauth/callback`.